Twenty minutes of a meeting separate two runs of the same administration script at a museum audio-guide company. The first run succeeded. The second gets a 401 on every request, and the code has not changed.

The likely cause is the token. An `org:admin` token obtained through an interactive `ant` CLI sign-in, as used for the Workload Identity Federation endpoints of the Claude Admin API, is short-lived. Recovery has two levels.

First, refresh the token by repeating the export in the same shell:

```bash
export ANTHROPIC_AUTH_TOKEN=$(ant auth print-credentials \
  --profile admin --access-token)
```

If the 401 responses continue, sign in again and then repeat the export. The login must be the same `ant auth login` command used originally: `ant auth login --profile admin --admin`, or the variant with `--scope "org:admin"` in place of `--admin` if that was the one used.